Sofia maintains her team's Claude Code self-hosted runner. After an upgrade, git reads fail in one large repository where someone once enabled git's split index, and searches that should reach into submodules are refused. The sessions in question don't have workspace trust.

Both symptoms match a breaking change to the self-hosted runner in Claude Code 2.1.353 (December 18, 2026). It affected git reads made without workspace trust in two ways: they fail when the repository has a split index, and they refuse to search submodules.

For the first symptom, Sofia can undo the split index in that repository:

```bash
git update-index --no-split-index
```

That command deals with the split index only. The refusal to search submodules is a separate part of the change, and it holds for git reads made without workspace trust.